**`system.message` event**

`system.message` is a mid-conversation system message in a Managed Agents session (beta, Claude API). Its content is appended to the session as a `role: "system"` turn. The `content` array is text-only, and each block has `type: "text"` and a `text` string. The event also has an `id` and an optional `processed_at` timestamp for when the message was processed.

```json
{
  "type": "system.message",
  "id": "<event id>",
  "content": [
    { "type": "text", "text": "Keep replies under five sentences." }
  ]
}
```